A single failed tool call is enough to block the shutdown of the original Compose project when a Claude Enterprise MCP tunnel is being switched to a second project on one Docker Compose host. To earn the go-ahead, keep calling tools from Claude and rechecking the proxy log of the second project, whose name is in `NEW`:

```bash
docker compose -p "${NEW:?}" logs mcp-proxy
```

You are finished when `request completed` appears there with status `200` or `202` and every call succeeded. Several calls may be needed, since either project can take one. The no-gap change procedure calls this step "Test the new project".